At closing time, a restaurant's staff assistant on Claude Sonnet 5.6 changes gear in two ways. It gives Claude a fresh instruction ("The kitchen is closed; help with the cleaning checklist only"), and it lowers how hard Claude works. The code appends both as system messages, one after the other.

The second is a per-message effort change, available in beta on the Claude API with the `mid-conversation-output-config-2026-07-01` header. It has `role: "system"`, empty `content` and the level in `output_config.effort`. Having no text does not exempt it here. When an effort-only message is next to a `system` message that has content, both messages must follow the placement rules for mid-conversation system messages. The developer should check the pair's position against those rules, not just the instruction's. The usual guidance also applies: add the effort message after everything already sent, and leave it in place on later requests.